**`failed` and `unknown` task statuses (MCP SEP-1686)**

`failed` and `unknown` are two terminal task statuses in SEP-1686 (Tasks), a Model Context Protocol proposal created 2025-10-20. The status definition for `failed` says the task lifecycle itself encountered an error, unrelated to the logic of the associated request. `unknown` is a fallback for unexpected error conditions in which the receiver, the party running the task, cannot determine the actual task state. Receivers SHOULD prefer `failed` with an error message when possible. The SEP is a historical record of the experimental tasks feature in the `2025-11-25` specification.